**The stored value wins on a message thread**

A message thread (beta, Claude Messages API) checks each later request against the fixed fields, the ones that can't change during the thread's life. Any difference between the value sent and the value stored gets the request rejected with a 400, and the message text names the offending fields. A running thread offers no way to alter such a field, so a change means starting a new thread. Clients recognize this case by the `error_code` `thread_fingerprint_mismatch`.